A travel-itinerary agent searches the web and calls several tools per request. Its developer planned to hand-build a table of cost, tokens and timing to sit beside the eval scores.

The hillclimb eval report surfaces such runtime values already. When `state.json` (schema `hillclimb/v2`) has no `perf_fields`, the renderer, which produces `report.html`, uses a default set of six: `cost_usd`, `in_tokens`, `out_tokens`, `web_searches`, `tool_calls` and `latency_s`. That covers this agent's needs.

To pick different columns, she would supply `perf_fields` as an array of `PerfField` objects. Each has the shape `{ id: string, label?: string, unit?: string }`:

```json
"perf_fields": [
  { "id": "latency_s", "label": "Latency", "unit": "s" },
  { "id": "web_searches" }
]
```

The default set applies only while `perf_fields` is absent.